**`parentSettingsBehavior` in new Claude Code managed settings**

`parentSettingsBehavior`, set to `"merge"`, makes Claude Code still apply the managed policy that Claude Desktop on third-party (3P) supplies after an administrator creates Claude Code managed settings. It is needed on a device, SSH host, or WSL distribution that has no Claude Code managed settings yet. A typical case is creating them in order to set `cleanupPeriodDays` to `36500` for users whose sessions must be kept. The administrator puts both keys in the new settings and deploys them together.